Tomasz administers Claude Enterprise for an architecture practice. The partners have asked him to let Claude choose the model for the staff's chats, and he needs to know where the switch is.

What the partners want is Auto, the model router that Anthropic announced in beta on December 14, 2026. It picks the model and effort level for each new chat in the unified Claude experience. Claude Enterprise admins turn it on in Organization settings > Models, so Tomasz opens Organization settings, goes to Models, and turns on the router there.

One condition applies before he tells the partners it is done. The beta is for eligible Claude Enterprise organizations, and not every organization is eligible. The Help Center has more information if he is unsure about his practice.